**Q: Reading a Claude Managed Agents event stream and I see `agent.custom_tool_use`. What is it asking of me?**

It asks your code to run a tool. A custom tool in Claude Managed Agents (beta) is one that your own code executes, and the exchange takes two events. The agent emits `agent.custom_tool_use` to request the call. Your side does the work and replies with a `user.custom_tool_result` that matches the request. Until that reply arrives, the agent waits.

With a self-hosted sandbox, your worker can be the code that handles this. If `get_order_status` is declared on the agent and registered with the worker, the worker performs the lookup and posts the `user.custom_tool_result`. A worker only answers tools that were registered with it.